**Q: Where should platform-specific request signing live in anthropic-sdk-ruby?**

It should run from that client's `provider_middleware`. REVIEW.md, the code review instructions in anthropics/anthropic-sdk-ruby (the Anthropic SDK for Ruby), addresses this under "This repository's own rules", the heading for rules about the repository's hand-written code.

The rule names three kinds of work done for one platform: request rewriting, signing and response decoding. When any of them does not run from that client's `provider_middleware`, reviewers report it as Important, in addition to the functional bugs they report. Signing for one platform placed elsewhere in the client falls under this rule, and so does rewriting a request or decoding a response for that platform.